**`workspace_id: null` in `2023-06-01` and its replacement**

`null` in an API key's `workspace_id` had two meanings in Claude API version `2023-06-01`: the key was scoped to the default workspace, or it was scoped to the organization. For other keys the field held the ID of their workspace. Version `2026-10-21` of the Admin API removes the field. Default Workspace detection now takes three steps: call List Workspaces with `include_default=true`, note the ID of the workspace named `"Default"`, and compare that ID with the key's `scope.workspace_id`.